Which of these tokens belongs to the billing team, and which to support? Renée administers agent integrations at a hotel group and has been answering that question from a spreadsheet that maps IDs such as `vcrd_...` to owners.

She can attach that information when the credential is created. In the Claude API's beta vaults endpoints, `POST /v1/vaults/{vault_id}/credentials` accepts two optional labeling fields next to the required `auth` object. `display_name` is a human-readable name of up to 255 characters. `metadata` is an arbitrary map of string keys to string values, limited to 16 pairs, with keys up to 64 characters and values up to 512 characters.

```json
{
  "display_name": "Billing MCP token",
  "metadata": {"team": "billing", "property": "lisbon"},
  "auth": {
    "type": "static_bearer",
    "token": "BILLING_TOKEN",
    "mcp_server_url": "https://mcp.example.com"
  }
}
```

Renée picks the keys herself, as long as they stay within those limits.